While drafting troubleshooting notes for a ski-resort lift-pass app, an engineer writes: "If a checkpoint shows an extra key hash, that probably caused the signature error." The line needs correcting before anyone follows it.

Checkpoints of the Access Transparency transparency log (beta) that are signed from February 5, 2027 also carry the hash of the ML-DSA-65 key, alongside the ECDSA one. When `axt-verify`, Anthropic's verifier for the log, hits a signature failure, it prints the 8-hex-digit key hash of every signature on the served checkpoint, so that hash will be in the list.

Its presence never explains the failure unless the installed `axt-verify` release has the ML-DSA-65 key built in. For a release without it, the notes should direct the reader to compare the ECDSA hashes with Anthropic's published key fingerprints, and to treat anything other than an outdated ECDSA key as a security finding.